Jack Hutton of Amazon Q in Connect, Amazon Connect's Claude-powered customer service assistant, described a pilot in Anthropic's case study where average handle time went up. "For one customer pilot, their average handle time actually increased. But this is because agents who normally would just transfer away hard contacts could now solve them," he said. The observation concerns that one pilot.